An industrial IoT platform was the planned next home for the agent architecture, KB schema and signal pipeline of ARIA (Adaptive Runtime Intelligence), the factory-maintenance project that won a prize at the Built with Opus 4.7 hackathon. The platform's owner also meant to spend his credits on further building and experimentation. As of Anthropic's June 15, 2026 article on the winners, both were plans, and they belonged to ARIA co-builder Idriss Benguezzou.